Grounding a social studies lesson in standards takes one of two paths, depending on whether the Learning Commons Knowledge Graph is connected. Without the connection, the instruction is that Claude works from its best knowledge and puts the disclaimer footer on the teacher plan. With it, Claude follows the Social Studies guidance in `references/learning-commons-kg.md`. This choice is Step 2 of the `k12-lesson-differentiation` skill in the anthropics/k12-teacher-skills repository.